**How does Claude learn that something went wrong in the shell?**

The shell behind the Claude API bash tool belongs to the application, so news of a failed command or a broken session has to come from the application too. It writes down what happened, attaches that description to the ID of the call Claude made, and flags the outcome as a failure. In API terms, the description becomes the `content` of a `tool_result` block, the call's ID goes in `tool_use_id`, and the flag is `"is_error": true`:

```json
{"type": "tool_result", "tool_use_id": "toolu_01A09q90qw90lq917835lq9", "content": "Error: command did not finish within 30 seconds", "is_error": true}
```